**Q: I wrote my tool and registered it in the agent-sdk-workshop's shared library under a new `notifications` category. What's left before my breakout can use it?**

A: One edit and a re-run. Each breakout in Anthropic's agent-sdk-workshop, which is built on the Python Agent SDK, has a `config.py` with a list called `TOOL_CATEGORIES`. Put your tool's category in that list:

```python
TOOL_CATEGORIES = ["knowledge", "notifications"]
```

Then run the breakout again, and the tool is live. The list holds category names, the keys of the `TOOL_CATALOG` dict in `02-breakouts/_shared/tool_library.py`, so you write `"notifications"` there and not a full tool name like `"mcp__notifications__send_slack_message"`. The same step works in any breakout's `config.py`.